The Qonto plugin, listed in the Claude marketplace, covers cards and expenses among its capabilities. With its connection, Qonto MCP, in place, Claude can manage three types of card in the user's Qonto business account: debit cards, virtual cards, and flash cards. Claude can also handle expense requests from the user's team.